# Design note: what decides where a team's requests go in the Claude apps gateway

An upstream's `groups` list in `gateway.yaml` (Claude Code v2.1.314 or later on every replica) admits only developers in the named identity provider (IdP) groups. Routing therefore depends on more than the order of the list.

**Denied models.** A team's upstream may answer with a `403` for the requested model. When that response is one that fails over, the request passes to the next upstream that the team's developers may use and that serves the model. An open upstream, one with no `groups` list, is available to every team.

**Strict separation.** A team stays on one upstream only if all upstreams have `groups` lists and none of the others lists a group that the team's developers are in. That design gives up failover for the team, and developers in no listed group receive a `400`.

**Token refresh.** Group membership isn't fixed at sign-in, because the gateway reads it again at every token refresh. An IdP that omits groups from a refresh leaves the developer with none, and the result depends on the configuration:

| Configuration | Result |
| - | - |
| `oidc.allowed_groups` is set | The session ends |
| Not set, and an open upstream exists | Requests move to the open upstream |
| Not set, and every upstream has `groups` | Requests fail with `400 you aren't in a group that can use this gateway` |

**Recovering the groups.** Setting `oidc.userinfo_fallback` to `true` lets the gateway take a developer's groups from the IdP's userinfo endpoint. It applies when that endpoint returns the groups claim and `oidc.google_groups` isn't set.